Several credential sources can be available to the Claude Platform `ant` CLI, and a workload may end up on the wrong one or in the wrong workspace. Diagnosing that takes four pieces of information: the source the CLI chose (profile, Google Cloud, federation, OAuth sign-in, or API key environment variable), the name of the active profile, the workspace scope of the active token, and the configuration directory paths. One command prints all four: `ant auth status`.